**Job 13 reports in, and the last message only mentions job 12**

An application sent Claude a result for job 12, got an empty response and discarded it. Now output arrives from a different async tool call, job 13. Since the history still ends with the `user` message about job 12, the new result goes into that same message. The Claude API allows one result per call in a message, and job 13 has none there, so adding it is enough, for running and final results alike. The same handling applies to any left-out response, including one truncated by `max_tokens` mid tool call.